Some Zoom Phone operations on a user are associated with more than one classic OAuth scope. Sending a fax, unassigning a phone number, updating a user's profile, assigning a calling plan to a user, deleting a voicemail or a call recording, and adding an extension's inbound block rule are among them. The Zoom plugin for Claude, in the anthropics/knowledge-work-plugins repository, lists each of these APIs twice in its classic scopes reference: once under `phone:write` and again under `phone:write:admin`.